A university on Google Cloud licenses a tutoring app whose maker runs on Claude Platform. The university's administrator is creating an encryption key that the app maker will register with Anthropic, and has been handed a mixed-case ID, `uprof_011CZkZCu8hGbp5mYRQgUmz9`, with no idea where it goes.

That ID is the university's user profile ID, and under Enterprise Frontier Safeguards (EFS) it goes on the Google Cloud KMS key as a label. At the point where Anthropic's Google Cloud KMS guide adds the organization label, the administrator also adds a label named `anthropic-efs-user-profile`. Its value is the user profile ID converted to lowercase, here `uprof_011czkzcu8hgbp5myrqgumz9`. The organization label is still added as well. Finally, the administrator sends the key's full resource name back to the app maker.